**Q: Document platform vs. supplementary platform in Brand Voice discovery: what's the difference?**

The discover-brand skill in the Brand Voice plugin sorts connected platforms into two classes before confirming the scope of a search. Document platforms are where brand guidelines, style guides, templates and decks live, and the skill lists five: Notion, Confluence, Google Drive, Box and Microsoft 365 (SharePoint/OneDrive). Supplementary platforms are Slack, Gong, Granola and Figma. The skill regards those four as valuable for patterns but not as places where brand documents are stored.